**Cost of the Agent SDK workshop's guided demo**

The four-stage guided demo in Anthropic's Agent SDK workshop, built on the Claude Agent SDK for Python, costs roughly under $0.10 at default settings with Sonnet (`claude-sonnet-4-6`) and maybe $0.30–0.50 with Opus (`claude-opus-4-6`). These are rough figures. The cost is printed after each turn in a line like this:

```
[done — 3 turn(s), $0.0234]
```